Dele leads a small startup that wants a bot to produce a transcript of a customer's Zoom call and run AI analysis on what was said. Knowing that a meeting started or ended is not enough for him, because he needs the meeting's media.

Pattern 4 in "Retrieve Meeting Details and Subscribe to Events" fits this product. The guide belongs to the partner-built Zoom plugin for Claude in anthropics/knowledge-work-plugins. Pattern 4 is real-time media events, and the guide says to use it for bot-based transcription, recording and AI analysis. Its plugin skills are `zoom-rest-api` → `rtms`, so Dele pairs the REST API skill with the skill for RTMS, the subscription type that carries real-time media in this pattern. RTMS is meeting-specific and delivers only the events and media for a specific meeting, which matches a bot that works on one call.